**Choosing between regular and self-hosted Claude Managed Agents. Does the choice affect where session transcripts live under Legacy ZDR?**

Yes, this is a real difference between the two. Claude Managed Agents is a stateful resource, and legacy zero data retention (Legacy ZDR) does not cover it. Its session transcripts persist until you delete them, so removing them is a step you take yourself, whether or not your organization has a Legacy ZDR arrangement for the Claude API. Self-hosted Claude Managed Agents is the exception to this exclusion, because in that setup you store the transcripts yourself. If you pick the regular option, include transcript deletion in your design.